A school district deploys Claude Desktop settings to Windows PCs through Intune, so its technician has no file to upload to the Enterprise Admin Console. The console reads `.reg` files, and he can produce one from a device that has the policy. The same approach works for Group Policy.

He opens Command Prompt in a folder that doesn't sync to a cloud drive and runs:

```bat
reg export HKLM\SOFTWARE\Policies\Claude claude-policy.reg /y
```

The command writes `claude-policy.reg` to that folder. If no file is written, or the console reads no settings from it, he replaces `HKLM` with `HKCU` and runs the command again.

`claude-policy.reg` holds every value in plain text, including any credential that the policy sets. He should delete it once the upload is done.